**What are hooks good for while Claude is implementing code?**

Hooks are the deterministic layer behind skills, which are only advisory, as Anthropic's AI-native SDLC playbook describes them. A hook runs on each action that matches it. Since file edits and shell commands make up most of what Claude does during implementation, the build phase is where hooks can end up firing most often. The playbook gives three jobs for them in that phase. They can block edits to protected paths such as generated classes or a frozen package. They can run the formatter and linter after file edits so drift never accumulates. They can also keep credentials out of the diff.